**`MCP_PROTOCOL_NEGOTIATION=legacy`**

`MCP_PROTOCOL_NEGOTIATION=legacy` opts a Claude Code install out of a default that arrived in version 2.1.295 (October 8, 2026). That release changed claude.ai connectors to negotiate MCP protocol version 2026-07-28 by default. The change was made for installs that fetch no flags.

```
MCP_PROTOCOL_NEGOTIATION=legacy
```